A newly hired chief of staff at a growing recipe-planning startup finds that whenever she asks why discounts get approved or how refunds are decided, the answer is "ask the founder." Nothing is written down. Anthropic's Founder's Playbook, its guide to building an AI-native startup, calls this the fundamental challenge of delegation at the Scale stage, the phase when operational systems have to run reliably and sustainably without being babysat. The work has two parts. First, identify the institutional knowledge that lives only in the founder's head or in undocumented workflows. Second, codify it into systems that are documented, auditable and transferable. Each "ask the founder" reply points her to knowledge that needs this treatment, and those three qualities give her a test for the finished system.